# Design note: attributing Claude Code cost to people and workspaces

**Goal.** One reporting job must show what each user spends on Claude Code, and it has to run for both a Claude Console organization and a Claude Enterprise organization.

**Choice of API.** The Usage and Cost Analytics API (beta, header `anthropic-beta: analytics-usage-cost-2026-08-24`) serves both organization types through one integration, which is among the reasons to prefer it over the legacy Claude Enterprise reports. Other reasons apply here as well. It groups by `actor` or `actor_type` together with other dimensions on usage and on cost, it returns every group in every time bucket instead of the top 100, and it ranks rows by a chosen metric over the full range or orders them by time bucket. Where a Claude Enterprise organization has access to project tags, it can also split by claude.ai project and project tag.

**Query.** Per-user Claude Code cost comes from the cost endpoint, `GET /v1/organizations/analytics/cost`, with these parameters added to the date range:

```
products[]=claude_code&group_by[]=actor
```

An actor is the identity that made a request. For the Claude Console organization there is a second option, the Claude Code Analytics API, which reports each user's Claude Code activity and estimated cost.

**Workspace scoping on Claude Console.** The default workspace needs no special case in analytics rows. It has a real `wrkspc_` ID that shows up in `workspace_id` and can be passed to `workspace_ids[]`. The job's name lookup does need care: List Workspaces skips the default workspace unless `include_default=true` is set. For an ID the job doesn't recognize, Get Workspace settles the question by returning `"name": "Default"` if it is the default one.